During a long troubleshooting chat in an HVAC technician's support app, a router moved the session from Claude Fable 5.1 to Claude Fable 5.2 and later returned it. Every request succeeded. The developer assumes that the reasoning therefore traveled intact both ways.

Only the first move preserved it. A conversation going from Claude Fable 5.1 to Claude Fable 5.2 keeps its reasoning. On the way back, the reasoning that Claude Fable 5.2 added is dropped, because Claude Fable 5.1 can't read those thinking blocks, the parts of a response that hold the model's reasoning. The Claude API raises no error when this happens, so a clean log proves nothing.

If the later turns should build on what Claude Fable 5.2 worked out about the fault, the developer keeps the session on Claude Fable 5.2 and doesn't route it back.